**Seeing how many tokens a Managed Agents session wrote to the prompt cache**

Tokens spent creating prompt cache entries in a Claude Managed Agents (beta) session are reported as two separate counts, one for each cache TTL (entry lifetime). Those that created 5-minute ephemeral entries are counted in `ephemeral_5m_input_tokens`, and those that created 1-hour ephemeral entries are counted in `ephemeral_1h_input_tokens`. The parent of both counts is `usage.cache_creation` on the session object, whose type is `BetaManagedAgentsCacheCreationUsage`. The response to `POST /v1/sessions` can include it, though the field is optional.